**Q: We set a custom data retention period on our Claude Enterprise org. That covers everything, including Claude Code, doesn't it?**

No. In the new unified Claude experience (Chat and Cowork unified), the custom data retention setting governs conversations, projects, and artifacts. It doesn't cover transcripts and memory kept by products outside chat and Cowork, including Claude Code (Claude Code on the web as well) and Claude Tag.

Some Cowork data is outside it too. Cowork history stored on a member's computer isn't covered, and neither are Cowork cloud sessions that a member starts directly, which are kept until the member deletes them.